**After stall detection, what other safeguards did Carpenter add before trusting the Feature Factory to run alone?**

Three more followed, in order. Michael Carpenter of Twilio said that once his Claude Code–based Feature Factory could detect stalls (an agent repeating the same tool call, oscillating, or going idle), he first put in safety floors, which replaced infinite budget defaults. Sandbox mode came next, providing isolation. Last was phase retry, which preserves partial progress when an agent hits its turn limit. He presented these as earned steps on the way from human approval gates after every pipeline phase on day one to headless runs by day 45.